"Old" and "new" in the database restore steps for self-hosted Claude Managed Agents label two releases only when the restore is part of an upgrade rollback. You can also restore a backup without changing releases. In that case, read both words as the one release that you run. The cost doesn't change: everything that clients wrote since the backup started is discarded.